Code sessions in Claude Desktop on 3P make an extra request when the Claude API is the inference provider (`inferenceProvider` set to `anthropic`). Besides sending inference traffic to Anthropic, they ask Anthropic for Claude Code's server-managed settings. The settings they request are those of the organization that owns the credential the app authenticates with, and they combine with the Claude Desktop configuration.